**Q: Which Zoom Meeting SDK build for Unreal does the Zoom plugin's reference actually describe?**

The Unreal "Versioning and Compatibility" reference in the partner-built Zoom plugin for Claude recorded its observed local package as version `v6.1.5.43366`, for Unreal Engine `v5.4.3`. The package name it recorded was `zoom-meeting-sdk-unreal-engine-6.1.5-full`. These values were observations of the package that was on hand locally when the reference was written. The file lives in the GitHub repository anthropics/knowledge-work-plugins, at `partner-built/zoom-plugin/skills/meeting-sdk/unreal/references/versioning-and-compatibility.md`. Its documentation baseline was the Unreal Meeting SDK docs tree that was current at the time of its crawl.